`history = []` starts a multi-turn conversation with Claude in a common Python pattern for the Claude API. The empty list holds the messages of one conversation, and the app hands that same list to a helper function each time the user writes. In this example the helper is `ask`, a function defined by the app itself:

```python
history = []

ask(history, "My rain jacket from order 4821 was delivered on November 2. "
             "It's unworn, but a size too small.")
response = ask(history, "Can I still return it?")
```